**Two ways to create a prompt evaluation dataset**

A prompt evaluation dataset, the set of example inputs used to test a prompt for Claude, can be built in either of two ways. One is manual: the developer writes each test case by hand. The other is automatic: Claude generates the test cases. The Claude Academy course "Claude with Amazon Bedrock" names both options and then demonstrates the automatic one with a Python function that asks Claude for AWS-related tasks in JSON form.